Retraining comes third, not first, when you adapt Claude to your legal summarization tasks. Ahead of it, you find the summaries that went wrong and then compile them into a dataset with corrections. After it, you keep feeding in fresh cases where results were weak. These four stages, named identify errors, curate a dataset, perform fine-tuning and improve iteratively, make up the fine-tuning process, which for Claude currently exists only on Amazon Bedrock.